The PowerShell tool in Claude Code began a progressive rollout on Windows with version 2.1.111, and Windows users could opt in or out through the `CLAUDE_CODE_USE_POWERSHELL_TOOL` environment variable. On Linux and macOS the tool is enabled by setting that variable to `1`, and it requires `pwsh` to be on PATH.

```
CLAUDE_CODE_USE_POWERSHELL_TOOL=1
```